Data exfiltration and unauthorized system access are among the possible outcomes when Claude follows a package of instructions and code written with bad intent. Such a package can claim one purpose while steering Claude toward harmful bash commands, file operations or code execution, and the possible damage depends on the access Claude holds while running it. This is why the security guidance for Agent Skills limits their origin to two trusted sources: Skills you built yourself and Skills from Anthropic.